**Q: Finance skills in Anthropic's Small Business plugin: what do they need connected, and what if nothing is?**

A ledger here means MYOB, NetSuite, QuickBooks, Xero or Zoho Books. "Required" applies only to the connected path, and each skill has a fallback.

- `month-end-prep` requires a ledger and falls back to statement/CSV uploads.
- `invoice-chase` requires a ledger; without one, an AR CSV goes in and drafted reminders come out.
- `tax-season-organizer` requires a ledger and falls back to CSV/document upload. Its tax math is US-only.
- `ap-processor` requires a ledger plus Mail (Gmail or Microsoft 365) and falls back to PDF/photo bill upload, with entries exported.
- `cash-flow-snapshot` requires either a ledger or a payments connector (PayPal, Square or Stripe) and falls back to CSV upload.